DSP onboarding is the capability that the PubMatic MCP (Model Context Protocol) connector for Claude lists for PubMatic Demand Partner accounts. DSP stands for demand-side platform. With this capability, a Demand Partner can submit DSP details and go-live configuration from within Claude. As with the connector's other functions, availability depends on the PubMatic account type, and only the tools that the authenticated account is entitled to are shown.